**Q: Does DataGrail's Claude plugin cover privacy request tickets and opt-outs? My understanding is that it has search tools for both.**

Your understanding is correct. The DataGrail plugin's tool list in the Claude marketplace includes `search_tickets` and `search_opt_outs`. Three more tools belong to the same area of privacy requests and tickets: `get_privacy_request_center`, `get_request_policies` and `get_ticket_activity_log`. Tickets also come up in the listing's description, which names syncing ticket status information into other project tools as one of the privacy operations tasks that the plugin automates using agentic workflows within Claude. Data subject reporting is the other example it gives.